"A coach binned last week's session by mistake, then got it back, and our catalog still says it's gone." That complaint reached the engineer who maintains a sales-training team's library of Zoom recordings. Her catalog treated every removal as final.

The fix comes from telling three events apart. The WebSockets event reference in the Zoom plugin, a partner-built Claude plugin in Anthropic's knowledge-work-plugins repository, lists them:

- `recording.trashed` fires when a recording is moved to trash.
- `recording.deleted` fires when a recording is permanently deleted.
- `recording.recovered` fires when a recording is restored from trash.

Because a trashed recording can come back, she can hide the catalog entry on `recording.trashed`, show it again on `recording.recovered`, and remove it for good only on `recording.deleted`. All three need to be checked in her app's event subscription.